**The `steps` array in an MCP Inspector load summary**

`steps` is the array that a `--load-scenario` run adds to the MCP Inspector's load-test summary. Each entry gives one step's `name`, `method`, `target` and `weight`, followed by the same counts, rates, latencies and messages as the totals, computed for that step alone. The totals stay at the top level of the summary, which means that thresholds judge the whole mix of steps.